**Q: Before I start, what does connecting GHES to Claude Code actually involve? Our network is fussy about browser redirects.**

The standard route is a guided setup. Claude generates a GitHub App manifest, a pre-filled description of the app, and redirects your browser to your GitHub Enterprise Server (GHES) instance, where you create the app in one click. That route depends on the redirect succeeding. If your environment blocks the redirect flow, use the manual setup instead: it is the alternative offered for this case, reached by choosing **Add manually** rather than **Set up automatically**. Either way, GHES support requires a Team or Enterprise plan, and an Owner or Primary Owner performs the connection.